**A 24-point accuracy loss for a few seconds of latency**

Accuracy slid from 97.5% to 73.5% in a claims-agent eval on the Claude API, in exchange for a median task time of 3.7s instead of 4.9s and a 90th-percentile time of 8.9s instead of 15.7s. Stepping effort down from `high` to `medium` or `low` trimmed slightly more time, yet accuracy stayed near 71 to 72%. The Claude Cookbook reported these numbers on November 2, 2026, and the change behind them was running Haiku 5.5 with thinking disabled.